**Same field names, so any domain list that the Messages API takes should pass validation on an agent too. Anything I'm missing?**

Three rules are tighter in Claude Managed Agents (beta), for `allowed_domains` and `blocked_domains` alike:

- **Size:** a list holds at most 64 domains.
- **Paths:** a domain listed for `web_fetch` can't include a path, so write `example.com` instead of `example.com/*`. A `web_search` domain may carry a path suffix such as `example.com/blog`, though plain hostnames are preferred.
- **Characters:** every domain must be ASCII. The Messages API accepts Unicode entries while recommending against them. In Managed Agents, enter an internationalized name in its `xn--` (Punycode) form.

A list that breaks a format or limit rule is rejected with a 400 `invalid_request_error` when you create or update the agent.